**What does Claude Code mean by this line about my mod? `first-mod: ui.render (ToolUse) threw while drawn: <error>; the engine drew its own`**

Claude Code ran into an error while drawing. The name in parentheses, `ToolUse` here, is the render site, the place in the interface being drawn, and the text after `threw while drawn:` is the error. It arose in one of two ways: while drawing the tree your mod's `ui.render` hook returned, or while drawing that site from the `props` your hook passed to `next`. The closing words, `the engine drew its own`, tell you the site is showing Claude Code's usual content. Read the error, find the value in your hook that triggered it, and correct that value.